The Habit phase of a Claude rollout is about making adoption last. One method is to get every user one scheduled task, a saved prompt that Claude runs automatically, such as a daily pipeline digest or a weekly report. Another is to attach Claude to existing rituals: the Claude-generated digest becomes the standard for the weekly pipeline review, and a Claude-assembled first draft becomes the standard for the monthly board deck.